# Pause with a $0 cap, or unlink? A guide for customers

Suppose an app that charges its Claude API usage to your organization through Linked billing must stop spending today. Linked billing belongs to the Claude Platform OAuth beta. A member with the Admin or Billing role has two controls on the Linked platforms page of the Claude Console, and either works no matter who first approved the app, because the connection is the organization's.

| | Set the app's spend cap to $0 USD | Unlink the app |
| --- | --- | --- |
| Effect | Every request is refused | The connection ends |
| Timing | About a minute | Typically about 10 seconds |
| Error the app gets | `linked_organization_spend_limit_reached` | `user_profile_billing_not_authorized`, or `401 authentication_error` on a request using the ended connection's access token |
| Email to your Admin and Billing members | None, since a $0 cap skips the cap emails | Yes, without naming who unlinked |
| How to resume | Raise or remove the cap | Link again; the developer can reuse your profile |

**Choose the $0 cap** when you plan to resume and want to keep the connection. It is the smallest cap available. The Console accepts whole dollars and has no practical maximum once the app is live. When you return to a nonzero amount, emails are sent at 80 percent of the cap and at the cap. A nonzero cap that has been reached blocks requests until 00:00 UTC on the first of the next month, unless you raise or remove it sooner.

**Choose to unlink** when you're finished with the app: click it, click **Unlink**, and confirm. The developer's User profiles page then shows your profile as **Unlinked**. The app's back end can also end the connection through the API, which emails you as well.